How frequently Claude reasons ahead of a reply, and how far that reasoning goes, falls within a larger quantity: the number of tokens Claude uses for the response as a whole. On the Claude API, the control for that overall token spend is called effort. The reasoning done before the answer has its own name, thinking. A developer tuning a coding assistant should treat them as separate things, with effort covering the full response and thinking being one part of what it covers.